The `x-should-retry` response header, with a value of `true` or `false`, controls retries for most methods of the Anthropic Go SDK, including `client.Messages.New()`. When a Claude API response includes it, the SDK follows the header instead of the status code. Some create methods, such as `client.Beta.Agents.New()`, differ: apart from a 429 response or a failure to connect, they return errors without a retry even with `x-should-retry: true`.